**What goes in the `allow` attribute on the Zoom Cobrowse agent iframe?**

The example agent page in the zoom-cobrowse-sdk skill, which belongs to the partner-built Zoom plugin in anthropics/knowledge-work-plugins, lists five permissions, each followed by a wildcard: autoplay, camera, microphone, display-capture and geolocation. The full element in that example is this:

```html
<iframe 
  id="agent-iframe"
  width="1024" 
  height="768"
  allow="autoplay *; camera *; microphone *; display-capture *; geolocation *;"
></iframe>
```

There is no `src` in the markup. A script fills it in later with the Zoom agent portal URL, once the agent's JWT has come back from the developer's token server.